**I'm pretty new to this. Every evening I open my calendar, see who I'm meeting tomorrow, and then look up their companies one by one. Could Claude Code do something like that, or is it stuck on one website at a time?**

It isn't limited to one site. With Claude Code's Chrome integration, which controls your browser through the Claude in Chrome extension, Claude works across tabs to collect information and finish a workflow spanning several websites. Run `claude --chrome` and describe the whole chain in one prompt:

```text
Check my calendar for meetings tomorrow, then for each meeting with
an external attendee, look up their company website and add a note
about what they do.
```

Because Claude shares your browser's login state, it can reach a calendar site you're already signed into. To let Claude act on a site, approve it when Claude Code asks.